**Skill scanning** is a check on the Claude Enterprise plan that applies when your organization has it turned on. Each third-party skill you upload or edit is examined for malicious content before it can run. Most scans finish in about one to two minutes. If the scan blocks a skill, you can't use it until you fix what was flagged and upload it again.